**Rescuing new tokens during a secret store outage**

Your secret store may be down at the moment `auth.claude.com` returns new tokens for a Claude Platform Linked billing customer (OAuth is a beta service). Refreshing again is the wrong response; repeat the write alone. Anthropic's Python sample calls `save_tokens()` as many as 5 times with pauses of `2**attempt` seconds, catching `OSError`, which you replace with your store's error type. When no write succeeds, the unsaved tokens travel to the caller, who must store them, on the `new_tokens` attribute of a `RefreshOnHoldError` built by `hold_error()`:

```python
error = hold_error(
    connection_id,
    "The refresh succeeded, but the new tokens could not be saved.",
)
error.new_tokens = tokens
raise error
```